**Dual context-isolation in the math-olympiad skill**

"Dual context-isolation" is a requirement on verifier agents in the math-olympiad skill from anthropics/claude-plugins-official. Each verifier is blind to two things: the solver's thinking trace, which was stripped earlier in the workflow, and the verdicts of other verifiers. Every verifier therefore thinks it is the first, and none receives social proof such as "3 agents already confirmed this". The skill also rules that a solver cannot verify its own solution; a different agent with fresh context must do it.